**Someone changed a package inside `node_modules/`. Will my next hill-climbing eval refuse to start?**

*I thought the runner fingerprinted everything it depends on.*

Expect the run to go ahead. In the `/claude-api hillclimb` loop, the eval scaffold's runner has a harness-integrity gate, which is a hash computed over three inputs: the runner's own file, any lockfile sitting beside it or in the directory it is run from, and the files named in `_state.json.harness_paths`. The contents of `node_modules/` are outside that set, as are interpreter versions, SDK versions and any file you left off `harness_paths`. All of those can change without tripping the gate, because it only detects changes to what it hashes. Keep the runner's dependencies pinned with a lockfile and `npm ci`.